**Answering a browser call your application won't run**

Your application may refuse a URL because of its scheme, replying `Error: Navigation refused. Only http and https URLs are allowed.` It may also receive a call for a member tool that is disabled or that it never implemented:

```json
{
  "type": "tool_result",
  "tool_use_id": "toolu_013h2Q55HcNwVyapSpy2s5ZG",
  "toolset_name": "browser",
  "is_error": true,
  "content": "Error: javascript_exec is not enabled in this environment."
}
```

Both situations are reported to Claude the same way as any other failure of the Claude API's browser use tool (`browser_toolset_20260801`): an error result flagged with `is_error: true`.